# Worked example: a forecast tool with one optional input (Python Agent SDK)

**Goal.** Define an MCP tool named `get_forecast` with the Python Agent SDK's `tool()` decorator. It needs a latitude and may also receive a number of hours, with 12 used when none is given.

**Step 1: select the schema form.** `input_schema` accepts a simple type mapping like `{"text": str, "count": int, "enabled": bool}`, which is the recommended form; a JSON Schema dict, meant for complex validation; or a TypedDict class. This tool has an optional input and no complex validation. A TypedDict suits it, because keys marked `NotRequired` are left out of the schema's `required` list.

**Step 2: match the imports to the interpreter.** From Python 3.11 onward, `typing` supplies both `TypedDict` and `NotRequired`. The `typing` module in Python 3.10 lacks `NotRequired`, so there both names are imported from `typing_extensions`, a package that the SDK installs on 3.10. The code below assumes 3.11 or later.

**Step 3: write the schema and the handler.**

```python
from typing import Annotated, Any, NotRequired, TypedDict
from claude_agent_sdk import tool


class ForecastArgs(TypedDict):
    latitude: Annotated[float, "Latitude coordinate"]
    hours: NotRequired[Annotated[int, "How many hours of forecast to return"]]


@tool("get_forecast", "Get the hourly forecast for a location", ForecastArgs)
async def get_forecast(args: dict[str, Any]) -> dict[str, Any]:
    hours = args.get("hours", 12)
    return {"content": [{"type": "text", "text": f"{hours}-hour forecast for {args['latitude']}"}]}
```

**Step 4: trace two inputs.** With `{"latitude": 48.1}`, the `hours` key is absent, `args.get("hours", 12)` gives 12, and the text block reads `12-hour forecast for 48.1`. With `{"latitude": 48.1, "hours": 6}`, it reads `6-hour forecast for 48.1`. Either way the handler returns a dict with a `content` list of blocks.